Which key takes which image when you built your own for a forward proxy on a Claude Enterprise MCP tunnel? In the Helm `values.yaml`, each image gets a `repository` and a `digest`, merged into the `gateway` and `tunnel` keys already present. Create the pull Secret ahead of deployment, list it under `imagePullSecrets`, and look for your digests in the rendered chart.

```yaml
gateway:
  image:
    repository: <gateway-repository>
    digest: <gateway-digest>
tunnel:
  client:
    image:
      repository: <client-repository>
      digest: <client-digest>
```

`tunnel-gateway` (the proxy) goes under `gateway.image`, and `tunnel-client` under `tunnel.client.image`.